**Decision guide: your own browser or a hosted one**

A driver for `browser_toolset_20260801`, the browser toolset in the Anthropic TypeScript SDK's beta helpers, can control a browser you run or one hosted by a provider. The choice decides who owns the network boundary and how uploads are checked.

**If you run the browser,** isolation is your job. Give each session its own container or VM with a fresh profile and no credentials. Mount only the upload roots (directories the model may upload from) and the download directory, and share no filesystem with other tools the model can call. Keep the API key, the toolset and the model loop outside. For uploads, the SDK ships a ready `filePolicy`:

```ts
import { BetaNodeFilePolicy } from '@anthropic-ai/sdk/helpers/beta/toolsets/node';
```

`BetaNodeFilePolicy` judges paths on the machine where the SDK runs, not inside the browser's container. The upload roots therefore have to appear at the same path in that container.

**If a provider hosts the browser,** egress rules and isolation are the provider's. A request that slips past your driver's interception can reach anything the provider's network can reach. A hosted browser also cannot mount your upload roots. Either refuse path uploads and rely on the `document_ids` input of `file_upload`, or check paths in the place where the browser runs.

**If you need your own file rules,** implement the `BetaFilePolicy` interface and pass your object as `filePolicy`. Build it on `betaCheckUploadPath(path, roots)`, which is exported alongside `BetaNodeFilePolicy`.

| Question | Self-run browser | Hosted browser |
| --- | --- | --- |
| Who sets egress rules and isolation? | You | The provider |
| Can your upload roots be mounted? | Yes, at the same path | No |